**Telling an MCP client how long to cache a prompt list**

HTTP servers use Cache-Control max-age to say how long a response can be reused, and Model Context Protocol (MCP) servers have an analogous mechanism for `prompts/list`. Under specification 2026-07-28, the server supplies a duration in milliseconds as a hint, and the client MAY keep the response cached for that long before it fetches the list again. The duration goes in `ttlMs`, a field that every `ListPromptsResult` must contain.

```json
{
  "resultType": "complete",
  "prompts": [{ "name": "code_review" }],
  "ttlMs": 600000,
  "cacheScope": "public"
}
```